`terraform apply` can end with an object created but unrecorded when you use the Anthropic Terraform provider (`anthropics/anthropic`). Three events cause this gap in Terraform state: a server error, a dropped connection, and an interrupted apply. Check whether the object exists, and import it if so. For a workspace, the `import` block looks like this:

```hcl
import {
  to = anthropic_workspace.research
  id = "wrkspc_01AbCdEf23GhIj"
}
```

Skip the import, and the next apply can create a duplicate or fail.